**Q: I'm new to making things and I don't have a 3D printer. Once Claude 3D Builds finishes a design, what do I get, and am I stuck without a printer?**

You are not limited to 3D printing. The last stage of Claude 3D Builds, which Anthropic calls "Build it," gives you parts and step-by-step instructions for your design. Files for 3D printing are one option at that stage, but Anthropic also says that Claude can help you build with other materials, and that help includes printable templates. Claude 3D Builds is the Claude feature that designs a 3D model from an object you describe, and it was introduced in beta on Dec 21, 2026.